**How does Claude Code on a laptop even learn that our org has the HIPAA configuration turned on? I assumed it came from the settings file we push out.**

It comes over the network from `api.anthropic.com`. That host carries the organization policy that tells Claude Code the HIPAA configuration is on, and Claude Code also needs it for Claude API requests and telemetry. The configuration itself is an organization setting on Claude Enterprise plans, applied by your Primary Owner. The managed settings that you deploy to computers are separate, and they apply whether or not the configuration is in effect.

Allow the whole `api.anthropic.com` host through your proxy and firewall over HTTPS on port 443.